**Can I just tell Claude to save a copy first?**

*Thinking I'd add "back up the file before you edit it" to my prompt and let Claude's text editor tool put copies in a `backups/` folder inside the project. Good enough?*

Move that job into your code. With `str_replace_based_edit_tool` on the Claude API, backups are something your application implements: it copies the file before allowing Claude to edit it. This matters most for important or production code.

The folder location needs to change too. Keep the directory that holds the copies outside the directories Claude is able to edit. If Claude can edit the project directory, a `backups/` folder inside it doesn't qualify.

Don't count on an undo command either. `undo_edit` was removed in `text_editor_20250429`, released April 29, 2025, and `text_editor_20250728` doesn't restore it.